**Is the Excalidraw plugin in the Claude marketplace the real one from Excalidraw, or some third-party wrapper?**

It is listed as the official one. The Claude marketplace entry named Excalidraw describes itself as "the official Excalidraw MCP app," and its one-line summary reads "MCP for creating interactive hand-drawn diagrams in Excalidraw." According to that listing, the app allows you to build interactive visual applications right in Claude, so the work of producing the diagram happens inside Claude itself. The marketplace page offers an "Add to Claude" link, which opens in a new tab, for adding the Excalidraw app.